To run the same checks as CI before a push, a contributor to Anthropic's TypeScript SDK uses the repository's lint and test scripts. No real endpoint is called by default, since tests that would call one stay skipped until an environment variable enables them. For a fast, narrow check while working, the underlying tools may be invoked directly. The anthropic-sdk-typescript `CLAUDE.md` names the two CI scripts as `./scripts/lint` and `./scripts/test`.